**Where the structured outputs schema goes in the beta Claude Messages API**

To specify the format of Claude's responses with a schema, a `POST /v1/messages` request should put it in `output_config.format`. Code that passes the schema at the top level of the request body is using the parameter that this field replaces, `output_format`. That older parameter carries a deprecation notice, and a future release will remove it, so existing integrations need to move their schema into the `output_config` object.